A real estate agent with a sprained wrist finds long typing slow, and she has a listing description to revise in Word. Some of the background she needs isn't in the document at all; it lives in an outside source.

Two sidebar features in Claude for Microsoft 365, Anthropic's product that puts Claude inside Excel, PowerPoint, Word, and Outlook, apply to her case. The first is dictation: she can talk to Claude in the sidebar instead of typing. Anthropic frames the choice as "Type or talk, whichever is faster." The second is access to connectors, which pull context from outside sources directly from the sidebar. She can speak her request for the revision aloud and use a connector from the same sidebar to bring in outside context. In Word, Claude's edits appear as tracked changes for her to review.